`io.modelcontextprotocol/clientInfo` and `io.modelcontextprotocol/logLevel` are the optional per-request fields in `_meta`, the metadata object of the Model Context Protocol (MCP) 2026-07-28. `io.modelcontextprotocol/clientInfo` has type `Implementation` and holds the client name and version; clients SHOULD include it on every request unless specifically configured not to. `io.modelcontextprotocol/logLevel` has type `LoggingLevel` and gives the minimum log level the server should emit for that request, though logging is deprecated in this revision.

```json
"_meta": {
  "io.modelcontextprotocol/protocolVersion": "2026-07-28",
  "io.modelcontextprotocol/clientInfo": {
    "name": "ExampleClient",
    "version": "1.0.0"
  },
  "io.modelcontextprotocol/clientCapabilities": {}
}
```